The design-system skill in Anthropic's Design plugin sets out four principles. "Consistency over creativity" holds that the system exists so teams don't reinvent the wheel. "Flexibility within constraints" asks that components be composable, not rigid. "Document everything" rests on the line "If it's not documented, it doesn't exist." The fourth, "Version and migrate," says that breaking changes need migration paths.